Hoping for a fallback, an engineer at a courier-routing company filled in all three sign-in options for HashiCorp Vault in the settings file of a self-hosted Claude Managed Agents server.

Two of them have to go. A `secret_store` section of `type: hashicorp_vault` has an `address`, a `prefix` (the name prefix reserved for the server), and exactly one login method:

- `approle`: a `role_id`, plus a secret ID that the server reads from `secret_id_file`.
- `kubernetes`: the service account token of the server's pod. It works only on a Kubernetes install of your own whose server pod has such a token, not with the server Helm chart.
- `token_file`: a token that Vault Agent, running beside the server, writes to a file.

Her server runs on a host, so she kept `approle`:

```yaml
secret_store:
  type: hashicorp_vault
  address: https://vault.internal:8200
  prefix: cma-server/prod/
  approle:
    role_id: <role-id>
    secret_id_file: /run/vault/secret-id
```